A custom IAM policy for Claude Platform on AWS is the alternative to the managed policies that AWS provides for common access patterns. Written in standard IAM syntax, it grants or denies individual actions in the `aws-external-anthropic` namespace on particular workspaces. This statement allows real-time inference:

```json
{
  "Effect": "Allow",
  "Action": ["aws-external-anthropic:CreateInference"],
  "Resource": "arn:aws:aws-external-anthropic:*:*:workspace/*"
}
```

On its own, that statement is not enough. The policy must also grant two AWS STS actions, `sts:GetWebIdentityToken` and `sts:TagGetWebIdentityToken`. With either one absent, requests fail with a 403 `permission_error`, even though the inference action is allowed.